**Q: I've built plenty of web carousels, and I always add prev/next arrows and `scroll-snap-type`. Those are what the `build-mcp-app` carousel guidance recommends too, right?**

It recommends leaving both out. The widget-templates reference of the `build-mcp-app` skill (mcp-server-dev plugin, anthropics/claude-plugins-official) lists patterns that it says tested well for a carousel, meaning a horizontal scroll rail of items inside an MCP app widget. One is to skip navigation chevrons, on the reasoning that users know how to scroll. The same pattern warns that `scroll-snap-type` can cause an initial render that sits a few pixels off flush. The advice is to omit that property and set `scrollLeft = 0` after rendering instead.